**Unsupported protocol versions under SEP-2575**

SEP-2575, the Model Context Protocol (MCP) proposal "Make MCP Stateless" created 2025-06-18, sets a rule for unsupported protocol versions. A server that receives a request in a version it does not implement MUST return a JSON-RPC error response, and on HTTP the status code MUST be `400 Bad Request`. The rule covers two cases: a version unknown to the server, and a known version that the server has chosen not to support, such as an experimental or draft version. The SEP is Final and kept as a historical record, with authoritative requirements in the current MCP specification.